Copying text out of chat messages is how a youth football league currently collects the fixture list that its agent writes. The organiser would prefer the actual file, saved by the league's PHP site.

Files from a Claude Managed Agents (beta) session are retrieved in two steps: list, then download. The list call is narrowed to one session by passing its `sesn_` ID as `scopeID`, along with the beta name `managed-agents-2026-04-01`. The download call takes the ID of one listed file:

```php
$files = $client->beta->files->list(
    scopeID: 'sesn_abc123',
    betas: ['managed-agents-2026-04-01'],
);
$content = $client->beta->files->download($files->data[0]->id);
file_put_contents('output.txt', $content);
```

Both methods sit on `$client->beta->files` in the PHP SDK. The listed files are in `$files->data`, and this example takes the first entry. `file_put_contents` then writes the downloaded content to local disk as `output.txt`.